**`json_decode()` with `associative` true in the Anthropic SDK for PHP**

PHP's `json_decode()` with `associative` true causes an empty JSON object to come back as an empty array when the JSON is encoded again:

```
[]
```

`REVIEW.md` in the anthropics/anthropic-sdk-php repository therefore has reviewers report this as "Important" on JSON that is encoded again, whether as a request body or as a response body the SDK passes on. Its instruction is to decode to `stdClass` instead.